A row count written in a notebook each Friday is how a craft-brewery distributor's sole developer tracks whether old access records have changed. A count cannot reveal a rewritten entry. The strongest evidence for the Access Transparency transparency log (beta) is a personal archive of checkpoints, the signed statements that commit to every entry so far.

Anthropic's verifier `axt-verify` writes the checkpoint it verified, verbatim, with `--save FILE`. Store those files somewhere you control, daily for example. Passing one back with `--from FILE` on a later run makes the log prove it still extends that checkpoint:

```bash
axt-verify --org <organization UUID> --state org.state --save march-01.checkpoint run
axt-verify --org <organization UUID> --state org.state --from march-01.checkpoint run
```

Months afterward, a consistency proof from the archived tree size must still lead to the checkpoint being served, or verification fails.